Two partners at a moving company handle their morning mail differently. One trusts the routine replies and wants them gone, while the other checks each against the customer's message. The inbox-manager skill in Anthropic's Small Business plugin covers both. Its email digest ends with an approval prompt asking whether to send all the drafted replies or review them one at a time.

If the owner says "send all," the skill tells Claude to send all the drafts and then report what went out. If the owner chooses review, Claude shows the drafts one at a time, with the original email placed above each draft so the owner can see exactly what is being answered.